**Which optional headers can accompany a file download?**

A request that downloads a file's content from the Claude API may carry up to three optional headers, two typed as strings and one typed as an array. The array holds `AnthropicBeta` values and travels in `anthropic-beta`. The two strings go in `anthropic-version` and `anthropic-workspace-id`. These headers belong to the beta Files API endpoint Download File, reached at `GET /v1/files/{file_id}/content`. A version header, for instance, is written in curl as follows:

```bash
-H 'anthropic-version: 2026-10-21'
```